**Solo dev, first Claude project. I'd like a single tool that covers more than just the AI calls. Which tracing partners are broader in scope?**

Look at Pydantic Logfire and PostHog, two partners that can receive Claude OpenTelemetry traces. Pydantic Logfire offers production-grade AI and general observability. PostHog is an all-in-one platform for building successful products.

Some background, since you're starting out: OpenTelemetry is a vendor-neutral tracing standard, and a trace is the full record of one request through your system. The Anthropic SDK can produce traces once you install it and register a tracer provider, and SDK tracing requires no special permission. You can also see each Claude request inside your application's own traces. Any platform that accepts the OpenTelemetry Protocol (OTLP) works as a target, not only these two.